The Parallel plugin for Claude, a tool for web search, research and scraping of public pages, comes with several suggested uses in its marketplace listing. It can find sources for a fact check or for a competitor analysis. It can act as a web scraper for data extraction from pricing pages. The listing also proposes using it to fact-check code examples against API docs.